**Q: During a cleanup, a teammate removed the user profile that a customer's EFS bucket was registered with. The customer has a newer profile, but activation is refused. Can we keep the registration?**

No, the fix replaces it. When you offer Enterprise Frontier Safeguards (EFS) on Claude Platform and a bucket's activation is refused after you deleted the customer's user profile, do three things:

1. Delete the bucket's registration.
2. Register the customer's bucket again, using their current user profile and a new bucket name.
3. Send your customer the new file and commands from **Finish setup**.

The new bucket name is part of the fix, so don't register again under the old one. The last step matters too: the customer needs the file and commands from the new registration, not the ones you gave them earlier.